A new hire on a board-game rules assistant is writing onboarding notes and hits a question nobody on the team can answer. Each request sends Claude a player's question plus a description of the JSON shape the answer must take. Which of those pieces sticks around afterward, and for how long?

The assistant uses Claude's structured outputs, whose zero data retention (ZDR) eligibility is "qualified", with restrictions that apply to Covered Models. Under those terms, the prompts are not stored and neither are Claude's outputs. The JSON schema is the only thing cached, and it is held for up to 24 hours since last use.

The assistant also defines tools with `strict: true`. Strict tool use runs through the same grammar pipeline as structured outputs, so the same terms cover it, and one note can describe both.